**Q: I assumed setting up a proper volunteer program meant weeks of drafting documents one at a time. Why would Claude change that?**

Weeks of piecing documents together is the approach that Claude Academy's use case "Create a volunteer management system" sets out to replace. The reason it gives for using Claude is that Claude can process complex information and synthesize frameworks, which lets you develop a volunteer management system with depth and sophistication. An organization working this way develops a complete system in hours. In the example, a tutoring nonprofit sends one detailed request, along with context about its program, and asks for role descriptions, an onboarding system, communication templates and a tracking system together.